Kwame leads infrastructure at an agricultural-sensor startup whose engineers already have accounts with the company's cloud vendor. He wants a dozen of them working with Claude Code through that vendor and needs to know what to hand out.

Claude Code supports cloud provider authentication on Amazon Bedrock, Google Cloud's Agent Platform, and Microsoft Foundry. The rollout has three parts. Kwame first follows the Claude Code setup for his chosen provider. Next, he gives each user the environment variables along with instructions for generating their cloud credentials. Finally, the users install Claude Code.

Each engineer sets the required environment variables before running `claude`. On Bedrock and Agent Platform, an engineer can also select **3rd-party platform** at the login prompt, which launches an interactive setup wizard.